Claude Agent SDK scored 97.5% on the internal web automation benchmark that solar installer Freedom Forever built for permit submissions on third-party sites, passing 39 of 40 runs. Rob Richardson, the company's VP of Product, said: "Claude Agent SDK scored 97.5% on our benchmark—we couldn't break it." According to Richardson, the other agent frameworks tested reached 20–60% at higher cost, and the one failed run was a rate limit issue from running dozens of parallel agents, not a fault of the agent itself.